`/commercial-legal:review`, in Anthropic's Commercial Counsel plugin, ends a contract review by offering four follow-ups. It can offer a stakeholder summary for the business owner and a redline .docx with tracked changes. It also offers to create a record in the CLM (contract lifecycle management) system, if one is connected, and to add the agreement to the renewal register, if auto-renewal was found.